# The writing sequence in the initiating-coverage skill's Task 5

Report Assembly, Task 5 of the initiating-coverage skill in the equity-research plugin of Anthropic's `anthropics/financial-services` repository, fixes the order in which Claude writes its analysis. Step 3 covers five quantitative sections that interpret the financial model, and Step 4 then turns to synthesis.

**First: Financial Analysis, 1,200-1,800 words.** Claude analyzes historical performance from the model and discusses trends in revenue, margins and cash flow. The writing leads with numbers and refers to specific charts and tables.

**Second: Projection Assumptions, 2,000-3,000 words.** The skill flags this one as critical and says it "separates amateur from professional analysis". It needs 8-12 points per product and 6-8 points per region, along with assumptions for margin, opex (operating expenses), capex (capital expenditure) and working capital.

**Third: Scenario Analysis, 1,500-2,000 words.** Also flagged critical, it must give specific quantified parameters for every scenario. The bull case states parameters, catalysts, probability and valuation. The base case is the most likely scenario, with its rationale. The bear case names downside triggers and parameters. A comparison table and analysis complete it.

**Fourth: Growth Drivers, 800-1,200 words.**

**Fifth: Valuation Methodology, 800-1,200 words.** This closes Step 3.

**Then: Investment Thesis, 800-1,200 words.** Step 4 opens here. The thesis rests on 3-5 key pillars of 200-300 words apiece, and each pillar leads with a key statistic, quantifies the financial impact and includes a timeline.